A veterinary clinic's reminder-writing agent was launched twice for the same day, and the developer wants to end only the duplicate, then clean up once the machine has really let go of it. The agent runs on Claude Managed Agents (beta) with a self-hosted worker, the process on her own hardware that handles sessions.

The stop endpoint targets one session through its work item:

```
POST /v1/environments/{environment_id}/work/{work_id}/stop
```

By default the shutdown is graceful and has two stages. The item first moves to `stopping`. At its next lease heartbeat the worker sees the request, cancels the session's in-flight tool calls and confirms, and only then does the item read `stopped`. Her cleanup should wait for that second state. One exception applies: a Python SDK worker can't cancel a synchronous `@beta_tool` custom tool, which may be left running. She sends the request from operations tooling outside the worker host, using the organization API key.